Compliance Access Keys work with every Compliance API endpoint apart from parts of the Safety Cases API. Their uses include the Activity Feed, chats, files, projects, sessions in apps such as Cowork and Claude Code, users, organization metadata and organization settings. Availability is narrower than reach, however: only an organization that is part of a Claude Enterprise tenant can provision this type of key.